**My scheduled Cowork task skipped a web page and never asked me**

*I was sitting at my computer when it ran this morning! Why no prompt, and how do I fix it?*

When a Cowork scheduled task starts on its schedule, Claude can't ask you about a link, even if you're at your computer. For a link that would need your approval, Claude doesn't fetch it and continues without the page. The exception is a task that runs in **Skip all approvals** mode, where Claude fetches any link without asking.

To let the task read that page, add the page's full address to the task's prompt. This applies to tasks that run on your computer in the latest version of Claude Desktop, and earlier versions and cloud tasks can differ.